**Q: We have several client apps connecting to one MCP server. I figured prompts were generic boilerplate that each app would have to keep its own copy of. Is that right?**

Neither part holds. Prompts in the Model Context Protocol (MCP) are pre-written instruction templates defined by the server, and they are reusable: multiple client applications can use the same well-crafted prompts, so your apps don't each need to write their own.

They don't have to be generic either. Specialization is one of their benefits, since a prompt can be tailored to your server's specific domain and capabilities. A document server's prompt for Markdown reformatting, for example, can accept a document ID and tell Claude to use that server's `edit_document` tool to make the changes.